**For the Anthropic Terraform provider's Bedrock example, I just export my organization ID like with the others, correct?**

Not for this one. The `bedrock` example in `anthropics/terraform-provider-anthropic` takes three variables instead of `organization_id`:

- `aws_account_id`
- `aws_region`
- `agent_role_arn`

Its credential differs too. It needs AWS credentials, whereas the other Claude Managed Agents examples need an API key or profile for the target workspace. When applied, the configuration creates an agent, a memory store, and a memory on Amazon Bedrock. The files are in `examples/managed-agents/bedrock/`.